When too many non-exploitable findings survive a single check in an LLM-based vulnerability scan, a majority vote can help. A team runs several verifiers that do not depend on one another, varying the angle each one considers or the model each one uses, and accepts what most of them conclude. Another option worth considering is a distinct judge to settle between what the finding agent and the verifying agent reported. Both suggestions come from Anthropic's guide of May 27, 2026, titled "Using LLMs to secure source code."